The `source` object in a Claude Messages API content block looks identical for a PNG and a PDF stored in the Claude Files API: `"type"` is `"file"` and `"file_id"` is the upload's ID. The difference sits one level up, in the block's own `type`, which is `"image"` for the PNG and `"document"` for the PDF.

```python
{"type": "image", "source": {"type": "file", "file_id": image_file.id}}
{"type": "document", "source": {"type": "file", "file_id": uploaded.id}}
```

Here `image_file` and `uploaded` are results of `client.files.upload` in the Python SDK (0.124.0 or later, no beta header). Amazon Bedrock and Google Vertex AI do not offer the Files API.